Rosa built an AI agent on Claude that works through a backlog of warehouse inventory mismatches. Short jobs finish, but she notices that the requests late in a long job are far larger than the first ones, and she worries that the longest jobs won't complete.

The growth comes from how an agent works. The agent sends Claude a new request each time Claude uses a tool, and each request includes every earlier tool call and result. Every request is therefore bigger than the one before it, and a long task can outgrow Claude's context window. For Rosa's agent to finish, each request must stay smaller than that window.

Three features can shrink her requests: tool search, context editing (in beta) and programmatic tool calling. She should first check whether tool definitions or tool results take up most of her tokens.